**Laying out a skill folder for Terraform**

Start from the `name` in your `SKILL.md` frontmatter when arranging a skill for the Anthropic Terraform provider, because the skill's single top-level folder has to carry that exact name. Put `SKILL.md` immediately under the folder rather than in a subfolder, and place every other file beneath the same root. You express this layout through the `path` argument of each `file` block in the `anthropic_skill` resource.

```hcl
# SKILL.md frontmatter has the name my-skill
file {
  path   = "my-skill/SKILL.md"
  source = "files/SKILL.md"
}
```